AI Fluency for Scientists (beta), offered on Claude Academy, names three abilities that learners have by the end. They can get help analyzing sensitive data without sharing the data. They can ask for answers that can be checked, with the code, assumptions and sources shown. They can also hand off a whole workflow and test whether the result can be trusted.